Since last week, an operations analyst named Deepak has had to click approve every single time Claude edits a record through a connected tool in Cowork. He filed it as a bug, and the ticket landed with the workspace administrator.

Before treating it as a fault, the administrator can check the Claude Compliance API activity feed for `org_cowork_mcp_always_allow_disabled`:

```
GET /v1/compliance/activities?activity_types[]=org_cowork_mcp_always_allow_disabled
```

This activity records that the "Always allow" option for connector tools in Cowork was disabled for the organization. After that change, each use of a connector tool that can make changes requires approval, which matches Deepak's symptom and is the intended result of the setting. Read-only connector tools are not affected by this setting, so turning it off changes nothing for tools that only read data.